**Choosing who answers model calls on a self-hosted Managed Agents server**

To get self-hosted Claude Managed Agents, ask your Anthropic account team for access. A self-hosted server sends its model calls to one of several backends. The Claude API is identified as `anthropic`, and a model gateway that you run yourself is identified as `gateway`, which comes with its own `format` setting. The remaining choices are `bedrock`, `vertex` and `foundry`. The backend is called the inference provider, and these five names are the values of `inference.provider`.